Not every Claude model takes all five effort levels (`low`, `medium`, `high`, `xhigh`, `max`), and certain models take none. An app written in Swift with the beta Claude for Foundation Models package is therefore limited to levels that its chosen model supports, for example when it pins one through `fixedEffort:`. The supported levels, if there are any, are declared on the `ClaudeModel` value, the package's type for identifying a model and its capabilities.